A sales-email drafting tool unlocks its Send button once the on-screen typing has paused for two seconds. On busy afternoons, a few prospects receive emails with no closing paragraph.

The typing effect comes from live previews in Claude Managed Agents: `event_delta` events that carry incremental text while the model generates. Previews are best effort. Under load the server may shed deltas for an event, in which case the client gets a contiguous prefix and then no further deltas for that event. A pause therefore says nothing about whether the draft is finished.

The buffered `agent.message`, emitted after the model request finishes, still arrives complete and is the authoritative record. The tool should enable Send only when that event arrives, match it to the preview by `id`, throw the preview away and send the message's content. An accumulated preview must never be treated as final.